Tens of thousands of teachers were waitlisted for an educator platform that had not yet launched when Anthropic published its case study on the company building it. The case study links that interest to the company's enterprise focus: each academic institution gets private cloud servers, as part of enterprise-grade security and compliance. The company is StudyFetch, whose learning platform runs on Claude.